One naming rule covers the whole Claude lineup on Amazon Bedrock's `bedrock-mantle` endpoint: the ID opens with a marker for the provider, a dot follows, and then comes the model name. That marker is `anthropic.`, called the provider prefix. A configuration file that stores one quick model and one general model would therefore list `anthropic.claude-haiku-4-5` for Claude Haiku 4.5 and `anthropic.claude-sonnet-5` for Claude Sonnet 5, and the application would send either string as the `model` value.